**Handling Claude Code authentication from the command line**

Signing in, checking the current authentication state and signing out each received a dedicated CLI subcommand in Claude Code on February 13, 2026, with version 2.1.41. To check status, for example, a user runs:

```
claude auth status
```

The other two subcommands in the group are `claude auth login` for signing in and `claude auth logout` for signing out.